Quality and purchasing live in different systems and departments, so a quality finding essentially never starts a sourcing action automatically, according to the `supplier-escape-to-alternate-source` skill. Within the Claude for Manufacturing plugin, that skill identifies exactly one handoff that crosses areas: the flag saying a named supplier caused a defect. Its contract is the file `shared/contracts/supplier-caused-flag.md`.